**Where the new Consumer Key comes from**

An organization migrating Claude Desktop away from the Salesforce beta needs a new Consumer Key for its MCP server entry. The key belongs to an agent registration: a Salesforce admin registers Claude Desktop as a local-machine agent and enters `http://localhost:53280/callback` as the redirect URL. Local agents do not need the consumer secret. The same admin also activates the **Salesforce** MCP server, and production orgs must have usage-based billing in place beforehand, unlike sandbox orgs. The registration happens in Salesforce's Headless Toolkit App as part of preparing the org.